A DevOps contractor has been hired for two days to give a small startup visibility into its Claude Code spending. He does not want to write the monitoring configuration from scratch.

Kashyap Coimbatore Murali's Claude Code ROI guide points to ready-made configuration files for its Prometheus setup. The first step is to clone the configuration repository and start the stack with Docker Compose:

```bash
# Clone the configuration repo
git clone https://github.com/katchu11/claude-code-guide
docker-compose up -d
```

The guide puts this ahead of everything else in its Prometheus setup, since it regards Prometheus as necessary for real ROI measurement: it supplies dashboards, historical data and visualizations suitable for executives. Once the stack is running, the contractor configures Claude Code to export its OpenTelemetry metrics, which for local development go to `http://localhost:4317`.